**Q: If I fork a Claude Code conversation, what does the fork actually know, and will all its file reads and commands clutter my main chat?**

A fork is a subagent that inherits the conversation so far, and its input matches its parent's. It sees the same system prompt, the same tools, the same model, and the same message history as the parent conversation.

Clutter isn't a problem on the output side. The tool calls that the fork makes stay out of the parent conversation. Your main chat receives only the fork's final result, so the searches, reads, and commands it performs along the way don't appear there.